**Q: How do I change what language Claude speaks in voice mode?**

A: Open Settings > General in Claude, locate Voice > Language, and select the language you want. That one choice covers both directions of a voice mode conversation: the language Claude speaks to you and the language it listens for when you talk. Don't look for it in the "Language" section under your profile icon on web or desktop. That section sets the display language of the interface, and voice mode's language is independent of it. If you want both the interface and voice mode changed, adjust each one in its own place.